**I gather that if I paste the full opinion, the claude-for-legal case-brief skill can pull out the court's exact words even though it won't write my brief. Is that so?**

Yes, in either drill-me or explain-to-me mode. When you paste the case text, the law-student plugin's case-brief skill can extract the court's own language verbatim into the Facts, Holding and Reasoning slots of the brief. This fits with its rule against briefing a case for the student, because the skill treats verbatim extraction as pointing at what the case says and not as writing on your behalf.